Backstory, a plugin in the Claude marketplace, makes a specific claim about the basis of its answers. In the words of its listing, users "Get answers based on what actually happened, not just what got logged in your CRM." CRM refers to a customer relationship management system. The listing describes the history that the plugin connects to Claude as including every email, meeting, and call alongside CRM records.